**Trying to bulk-delete chats on claude.ai. No "Select" option anywhere. What now?**

The way in depends on which layout your library shows in the web version of Claude (consumer plans such as Claude Free and Claude Pro):

- If you don't see "Select," click the filter icon first.
- If your library has a Chats tab, hover over a chat, click "···" and then click "Select."
- If your library has tabs but no Chats tab, hover over a chat in Recents and select its checkbox.

From there, tick the checkboxes of the other conversations or click "Select all," click "Delete," and confirm with "Delete" again. Make sure the view is limited to chats first, through the "Chats" tab or Type set to "Chats," so that "Select all" doesn't pick artifacts too.